**First time exporting everything from the Claude Academy enrollments endpoint. How do I walk through all the pages, and how will I know I've hit the end?**

Each response from the Admin API's `GET /v1/organizations/academy/enrollments` has a `next_page` value. Put that value in the `page` parameter of your next request, and repeat the filters and order that you used before. You are finished when `next_page` is `null`, which marks the last page.

```http
GET /v1/organizations/academy/enrollments?order_by=updated_at&order=asc
GET /v1/organizations/academy/enrollments?order_by=updated_at&order=asc&page=NEXT_PAGE_VALUE
```

Here `NEXT_PAGE_VALUE` stands for the `next_page` from the first response. Notice that `order_by` and `order` stay the same in both requests.